Priya is sponsoring a change to the Model Context Protocol (MCP) and has been keeping a spreadsheet of which rules in the proposal have tests and which do not. Nobody else can find it, and it drifts out of date.

SEP-2484, a Process SEP created 2026-03-27 with status Final, gives this record a standard home: the traceability file. It is a structured YAML file named `sep-NNNN.yaml`, where NNNN is the SEP number, and it lives in the MCP conformance repository. It maps each normative requirement in the SEP's Specification section to the conformance check that exercises it, or documents why that requirement is excluded. For SEP 1234, Priya's spreadsheet becomes `sep-1234.yaml`. The file is required for Standards Track SEPs that change observable protocol behavior. SEP-2484 is preserved as a historical record, and the current MCP specification is authoritative.